A CA for a manually provisioned MCP tunnel should meet the tunnel's certificate requirements on any distribution, without depending on what the local `openssl.cnf` supplies. For Anthropic's Helm chart version 2.1.0 (MCP tunnels on Claude Platform are in research preview), the way to get this is to spell out basic constraints, key usage and the subject key identifier on the command line. Each is passed with `-addext` to `openssl req -x509`, using OpenSSL 1.1.1 or later:

```bash
openssl req -x509 -newkey rsa:2048 -nodes \
  -keyout data/ca.key -out data/ca.crt \
  -days 3650 -subj "/CN=mcp-tunnel-ca" \
  -addext "basicConstraints=critical,CA:TRUE" \
  -addext "keyUsage=critical,keyCertSign,cRLSign" \
  -addext "subjectKeyIdentifier=hash"
```